**Six Zoom meeting webhook events and their payloads**

A webhook is a message that a service sends to an application's HTTPS endpoint when something happens. The partner-built Zoom plugin for Claude, kept in the anthropics/knowledge-work-plugins GitHub repository, has a use case called "Meeting Details with Event Subscription". Its event reference lists six webhook events for Zoom meetings, and they fall into three pairs, each with a beginning and an end.

The first pair marks the life of the meeting. `meeting.started` fires when the host starts the meeting, and its key payload fields are `id`, `topic`, `host_id` and `start_time`. Its counterpart, `meeting.ended`, fires when the meeting ends and carries `id`, `end_time` and `duration`.

Attendance makes up the second pair. A user joining triggers `meeting.participant_joined`, which carries `participant.user_id`, `participant.user_name` and `participant.join_time`. A user leaving triggers `meeting.participant_left`, whose listed key fields are `participant.user_id` and `participant.leave_time`. The `participant.user_id` field appears in both, so a departure can be matched to an earlier arrival.

Screen sharing supplies the last pair. When a share begins, `meeting.sharing_started` fires with `participant` and `sharing_details`. When the share ends, `meeting.sharing_ended` fires, and the only key field listed for it is `participant`.

| Event | Trigger | Key payload fields |
|---|---|---|
| `meeting.started` | Host starts meeting | `id`, `topic`, `host_id`, `start_time` |
| `meeting.ended` | Meeting ends | `id`, `end_time`, `duration` |
| `meeting.participant_joined` | User joins | `participant.user_id`, `participant.user_name`, `participant.join_time` |
| `meeting.participant_left` | User leaves | `participant.user_id`, `participant.leave_time` |
| `meeting.sharing_started` | Screen share begins | `participant`, `sharing_details` |
| `meeting.sharing_ended` | Screen share ends | `participant` |